Nothing has to be switched on to make Claude Opus 5.5, Claude Opus 5.6 or Claude Sonnet 5.6 reason before replying, because thinking is permanently active on them. A PHP developer reviewing a pull request might see one call with no thinking configuration and another that carries the line below. In the Anthropic PHP SDK the two are equivalent on these models: the `thinking:` argument of `$client->messages->create()` may be dropped, or it may be set to the adaptive type.

```php
thinking: ['type' => 'adaptive'],
```